Marcus looks after approved tools for a university research office on Claude Enterprise. He spent the morning adding Claude Desktop add-ons to the approved list without trouble, yet he can't flip the switch that enforces the list.

This is how permissions work for the desktop extension allowlist, the list of local MCP servers that members may install in Claude Desktop. His custom role sets **Libraries** to **Can manage**, which on Enterprise plans lets a member change the list but not the toggle. Turning the allowlist on takes an Owner or, on Enterprise plans, a member whose custom role has **Owner access**. On Team plans it takes an Owner. Marcus should ask one of those people to open **Organization settings > Connectors** and turn on **Limit the desktop extensions that your team can install on their desktop.**